Kenji has taken over an e-commerce site from a previous manager and inherited years of tracking that nobody documented. He wants to see what is in there, go through it piece by piece, then prepare fixes and check them first.

The `google-tag-manager` skill is meant for this kind of work. It is part of Google Tag Manager by Markifact, a plugin in the Claude marketplace, and the listing describes it as working with Google Tag Manager (GTM) through Markifact. The uses it names include container audits, reviewing tags, triggers and variables, building tracking changes in a workspace, and previewing.

Kenji's plan maps onto that list. A container audit gives him the overall picture, a review of tags, triggers and variables covers the individual pieces, and his fixes are built in a workspace and previewed. The plugin's listing says every change waits for his approval.